A list of paths to watch is something a TypeScript Agent SDK hook may return or skip, and it goes in the `watchPaths` string array that the `CwdChanged` and `FileChanged` events accept. A worktree's path is different, since the field holding it is mandatory: `worktreePath` is a required string whenever the `hookSpecificOutput` names the `WorktreeCreate` event.

```typescript
type PathOutputs =
  | { hookEventName: "CwdChanged"; watchPaths?: string[] }
  | { hookEventName: "FileChanged"; watchPaths?: string[] }
  | { hookEventName: "WorktreeCreate"; worktreePath: string };
```